**Q: I'm a marketer, not a developer, and a colleague mentioned Adobe CX Enterprise Coworker for Claude. I assume I can just ask it things in ordinary sentences. Is that right, and what sort of things can I ask for?**

That's right. Adobe CX Enterprise Coworker, a plugin in the Claude marketplace, is used through natural language, meaning everyday written requests. Its listing names marketers and business practitioners as the users and describes three kinds of activity: accessing insights, analyzing customer experiences, and completing marketing tasks. All three apply across Adobe CX Enterprise. One condition affects how you phrase requests: the listing says its AI Assistant is currently supported in English only, and non-English inputs may produce inconsistent or erroneous results.